**Questions from a red team planning its Cyber Verification Program deployment**

These answers concern Anthropic's Cyber Verification Program (CVP). Approved Users are the people admitted to the Granted Workspace, the workspace covered by the grant. The first four answers hold for both Red Team Access and Specialized Access.

**We have 22 testers, 3 supervisors and 10 workload identities. Are we over the limit?**
No. The limit is 25 Approved Users who personally perform or directly supervise the approved work, and workload identities are not counted. A 26th person needs an additional seat, which you can request in writing, including by email.

**Can the rest of the company use the model through our proxy?**
No. A gateway or proxy that you operate in front of the model may admit only Approved Users or their workload identities, and it needs its own short-lived credential.

**Who may read the proxy's transcripts?**
Logs and transcripts stay limited to Approved Users and your security, IT-administration, or trust-and-safety teams.

**Is an allow-list on each machine enough to control outbound traffic?**
Not where the model performs offensive or agentic work. There, the outbound allow-list has to be enforced off the host, and the traffic has to be logged. A workstation used only for interactive prompting may keep its allow-list on the host, provided the agentic work runs in a sandbox that cannot alter the list.

**We are a government entity with Red Team Access. Does our authorization waive any of the above?**
It does not. A FISMA Authority to Operate with an annual independent Inspector General assessment against NIST SP 800-53, or an equivalent national scheme, satisfies only Managed Devices, Background Checks, and Incident Procedure. The seat limit, gateway rules, and network egress rules still apply.